**Q: How does a research agent on Claude Managed Agents get onto the web? I figured I'd be wiring up my own search tool.**

The agent toolset already includes it. In Claude Managed Agents (beta), add the `agent_toolset_20260401` tool when creating the agent, and enable `web_fetch` and `web_search` through entries in its `configs` list. The toolset's `default_config` can also set the permission policy to `auto`. In Python, as an argument to `client.beta.agents.create`:

```python
tools=[{
    "type": "agent_toolset_20260401",
    "default_config": {"permission_policy": {"type": "auto"}},
    "configs": [
        {"name": "web_fetch", "enabled": True},
        {"name": "web_search", "enabled": True},
    ],
}]
```

Copies that the agent spawns through a `{"type": "self"}` roster entry have the same tools, so they get web access too.